Where do tool results belong in a message history sent to Claude on Amazon Bedrock? They come third, after the person's original question and after the assistant message in which Claude asked for the tool, and before Claude's closing reply. In the Claude Academy Bedrock example, the history holds three messages at the point of the final call, the last being the result of `get_current_datetime`. Claude's answer then completes the four-part flow of a tool use conversation.